**Q: I run a small landscaping crew, and I figured the Zapier for Home Services plugin was really just for plumbers and HVAC techs. Am I out of luck?**

No, landscaping is on the list. The Claude marketplace listing for Zapier for Home Services says the plugin is built for six kinds of companies: plumbing, HVAC, roofing, electrical, cleaning and landscaping. A landscaping business is therefore one of its intended users.

The listing also describes two ways to run the plugin's tasks. A task can be done once from a chat, or it can be kept running as an automation. Appointment reminders, for example, can be sent a single time or every evening.